`order_by` names the metric that the Usage and Cost Analytics API (beta) uses to rank rows. The ranking runs across the whole requested range, and the largest rows come first by default. Adding `order=asc` reverses that, so the smallest rows lead. On the usage endpoint the default metric is `total_tokens`, and on the cost endpoint it is `amount`, the cost after discounts and before any credits are applied.